**What `/code-review` and `/code-review ultra` cost**

`/code-review`, Claude Code's local review, counts toward your normal usage. `/code-review ultra` (ultrareview, a research preview whose pricing may change) costs roughly $5 to $25 per review after any free runs, depending on the size of the change. Pro, Max, and Ultra accounts get three free runs once, with no refresh, and then pay in usage credits. Team and Enterprise plans have no free runs and bill the organization. Paid reviews require usage credits to be turned on.